Midway through building a notification service, Omar found that the work needed to touch a file his plan never mentioned. The code moved on and the plan document stayed as it was. He figured he would tidy up the document later.

Claude Academy's AI-native SDLC playbook says not to leave that gap. The plan approved in Claude Code plan mode is committed as `plan.md`, and when implementation departs from it, `plan.md` is updated in the same commit as the change. This matters because the PR review play in Stage 5: Deploy checks the eventual diff against `plan.md`. Omar therefore adds the extra file to `plan.md` and commits it with the code that touches it. The playbook also suggests considering a hook to enforce synchronization between the plan and the implementation.